An accountant at a small bookkeeping firm has just signed a client who holds crypto in several wallets, and she wants the whole account set up from nothing, through to finished books, without working out the order of tasks herself. She uses Claude Code, and she finds the TRES Finance plugin in the `anthropics/claude-plugins-community` GitHub repository. It is the official TRES Finance plugin for Claude Code, covering blockchain accounting workflows, ledger management and transaction analysis.

One of the plugin's skills matches her job: `tres-onboarding`. It orchestrates the end-to-end onboarding of a new entity, customer or account into TRES Finance, taking the user through the process step by step. Because her client is a new customer and she wants the full setup, she can ask Claude to "onboard new customer", which is one of the example requests that the skill is written to respond to.